# Worked example: an auth audit as a Claude Code workflow

A developer wants every endpoint under `src/routes/` checked for missing authentication. She is on a Pro plan, so she has already turned on dynamic workflows from the Dynamic workflows row in `/config`. A dynamic workflow is a script that Claude writes to orchestrate many subagents. She wants one for this task only, with the session's effort level left alone, so she types:

```text
ultracode: audit every API endpoint under src/routes/ for missing auth checks
```

Claude Code highlights `ultracode`, and Claude writes a workflow script instead of working turn by turn. Writing "use a workflow" or "run a workflow" would have counted as the same opt-in. The keyword affects only how the work is structured: tool calls from the workflow's agents pass through the same permission checks and sandboxing as any other tool call in her session.

The run executes in the background and her prompt stays responsive. She types `/workflows`. Because this is the session's only run, the progress view opens immediately. With several runs she would see a list of running and completed workflows first, where selecting a running one and pressing `x` stops it without opening it.

Inside the view she pauses the run with `p`, then presses `p` again to resume. She selects one running agent and restarts it with `r`. She checks her focus before using `x`, because that key stops the selected agent but stops the entire workflow when focus is on the run. The audit does what she wanted, so she presses `s` to save the script as a command.

Her colleague already has a skill that fans a similar audit out to workers. He can point Claude at that skill, or at a folder of subagent prompts, and ask for a workflow that does the same thing.